Seeing usage and estimated spend across several organizations at once is possible for tenant admins in Claude for Government, provided they are at eligible customers. This cross-organization view, which launched in beta according to the Dec 17, 2026 Claude changelog entry, lives in the tenant admin portal on the Analytics page.